**The `model` option of `query()` in the Claude Agent SDK**

`model` is the field in the `options` object of `query()` that selects which Claude model the agent uses. `query()` is the Claude Agent SDK's TypeScript function for running an agent. The SDK's Hello World example lists four values for this option: `"sonnet"`, `"opus"`, `"haiku"` and `"inherit"`. Each is passed as a string.

```typescript
const q = query({
  prompt: 'Your prompt here',
  options: { model: "sonnet" }
});
```